**Installing `ant` with `go install`**

`go install` installs `ant`, Anthropic's CLI for the Claude API, from source. This method requires Go 1.26.11 or later.

```bash
go install github.com/anthropics/anthropic-cli/v2/cmd/ant@latest
```

The resulting binary is placed in `$(go env GOPATH)/bin`. That directory needs to be on your `PATH`, so add it if it is missing:

```bash
export PATH="$PATH:$(go env GOPATH)/bin"
```